**Q: How do I mirror the self-view in a Zoom Layers API app?**

Set `cameraModeMirroring`, which the Zoom Apps Layers API offers in camera mode from v5.13.5 onward. Camera mode is the mode that overlays content on the user's own camera feed. The option does not apply to immersive mode, which controls the entire meeting view.

The partner-built Zoom plugin's zoom-apps-sdk skill passes it to `drawParticipant` when drawing the user's own video. In this call `myUUID` identifies the user, and `rtWidth` and `rtHeight` hold the virtual camera frame size:

```javascript
await zoomSdk.drawParticipant({
  participantUUID: myUUID,
  x: 0, y: 0,
  width: rtWidth, height: rtHeight,
  zIndex: 1,
  cameraModeMirroring: true  // v5.13.5+ — mirror for self-view
});
```